**Q: If one of my employees uses the Claude Small Business plugin, can they pull up QuickBooks data they're normally blocked from?**

No, the permissions you've already set in your connected tools still hold. With the Small Business plugin, Claude reads what the user's own account in each tool is able to read, and it can't see data that person doesn't already have access to. So an employee who can't view something in QuickBooks today can't view it through Claude either. The same rule covers the other tools you connect, such as your payments, CRM, email or file accounts.